**When to put a cost code on a Claude Enterprise project**

The time to attach a charge code or client-matter number to a Claude Enterprise project is before work on it begins, Anthropic advises. Earlier spend doesn't receive a tag that is set later, and anything done outside a project goes untagged too. Both limits apply to project tags, the spend-grouping feature announced in beta on November 6, 2026.